How many pieces of a project's work can run at once in Claude Desktop on third-party (3P) depends on the app version and the device's memory. The base figure is five per project. From version 20.12914.0, a project may run more, with a ceiling counted over every project: one per 3 GB of memory, or six when the device has under 18 GB. A 24 GB device therefore allows going over five until eight are working in total. The units being counted are threads, the project tasks that Claude launches from a project chat.